**Single responses and the `f` key in Claude Code's `/btw` overlay**

The `/btw` overlay in the Claude Code terminal gives one response per side question and has no follow-up turns. Asking another `/btw` question is how you continue the thread. In local sessions only, pressing `f` forks the exchange into a background subagent, which inherits the parent conversation plus this question and answer and has full tool access. You remain in the current session, and the fork appears in the panel below your prompt.